Planning an overnight job that processes a linked customer's documents in bulk? If it runs as a batch on the Claude API, expect the cost on your own organization's bill, charged in the normal way. Every request in the batch should go out as paid by you: omit `billing_policy`, or set `bill_to` to `self`. The reason is that Message Batches can't bill a customer through Linked billing, the beta Claude Platform OAuth feature for customer-paid usage. If Anthropic has limited your organization to billing customers, batches aren't available to it.